The seat count on the first day of a billing cycle determines the regular charge for that cycle, and the organization pays it at the start of the cycle. This is how monthly billing works on the Claude Team plan. Removing members partway through a cycle brings no immediate credit or refund; their seats become available to assign to other team members.